The report-pack skill in Anthropic's Small Business plugin can deliver an owner's report on a cadence, meaning a recurring schedule such as every Monday morning. It limits how often Claude may propose that schedule. The offer is made once, after a run the owner found useful, and then never again. The skill lists this among the things to avoid as "Do not offer the cadence twice."